**Enterprise Frontier Safeguards for platforms on Google Cloud: the basic model**

A platform, in Claude Platform terms, is a company that serves Claude to its own customers, called end customers. When such a company runs Claude models on Google Cloud (Google managed) from a Google Cloud project, it can offer those customers Enterprise Frontier Safeguards (EFS). EFS is in beta; Google Cloud labels the same stage Preview.

The defining property is where data lives. Retained prompts and responses go into a Cloud Storage bucket in a project that belongs to the platform.

The second property is per-customer identity. Every end customer gets a separate user profile inside the platform's Anthropic organization, and the platform attaches that profile's ID to each request it makes on the customer's behalf. Suppose customers A and B both send traffic through the same EFS-enabled project. Because their requests carry different profile IDs, an issue with A can be isolated from B.

What the bucket contains depends on one setting in the Terraform module that creates it:

```hcl
contents = "records_transcripts_cases"
```

With this line in place, the platform can review possible misuse. The bucket stores three kinds of material: records, which are encrypted copies of prompts and responses; Safety Cases; and readable text copies of the prompts and responses that were flagged.

EFS has limits on which traffic it covers. Batch prediction falls outside it. The setup is organized around the US multi-region, EU multi-region and Global endpoints, and a platform that wants a regional endpoint has to raise that with its Anthropic account team before using one.